**The wrong-but-plausible answer check**

The wrong-but-plausible answer check tests whether a test-based grader, one that scores outputs by running tests, is too lenient. The eval's builder deliberately writes an answer that looks reasonable but is incorrect, submits it to the grader, and confirms that it fails. If it passes, the tests are not thorough enough to catch wrong answers, and incorrect outputs from the Claude application under evaluation can pass as well.